**A Git sync finished, but members see the old plugin**

After a Git synchronization stores a new version of an unpinned organization-owned plugin in Claude Enterprise, members may keep receiving the previous one. A save in claude.ai can have the same result. When content scanning is on, versions from these two origins are either served immediately or held back for their scan. The holding also occurs on member-owned plugins, and on pinned plugins when the version was saved in claude.ai. The Plugins API term for a version in this stored-but-unserved state is a waiting version.